**One size check for customers on different clouds**

Customers of a quiz-generation tool for corporate training each reach Claude through their own cloud account. The tool's developer wants to warn an instructor that an uploaded course manual is too long before anything is generated, and needs to know where such a check will work.

Token counting, which estimates a message's input tokens before it is sent, is available for the Messages API with all models on five cloud platforms:

- Amazon Bedrock
- Claude Platform on AWS
- Claude Models on Google Cloud (Anthropic managed)
- Claude Models on Google Cloud (Google managed)
- Microsoft Foundry

On any of these, the warning can be enabled whichever Claude model the customer picks. Amazon Bedrock (bedrock-runtime) is a separate entry with narrower support: only Claude Opus 4.6, Claude Opus 4.5, Claude Sonnet 4.6 and Claude Haiku 4.5. The tool should therefore record which of the two Bedrock options a customer uses.